Claude Managed Agents keeps session transcripts until you delete them. It is a stateful resource, and Anthropic lists it among the things that legacy zero data retention (Legacy ZDR) does not cover, so holding that arrangement does not cause the transcripts to be removed. There is one exception, self-hosted Claude Managed Agents, in which you store the transcripts yourself.